**Q: I assumed the Business API Inbox for WhatsApp plugin in the Claude marketplace only lets you read chats. Is it view-only?**

No, it acts on chats as well as surfacing them. According to its listing, the plugin from IniTech Software (TimelinesAI) first lets you find, from Claude, the chats in your TimelinesAI WhatsApp Business API inbox that need a reply. From there you can answer them and send approved templates. You can also organize the inbox by putting labels on chats, assigning them, and closing them. The messages you send this way are real ones, and the listing tells users to check them before sending.